# Proposal memo: tooling for a pricing-report agent on Claude Platform

**Requirement.** The agent collects competitors' current published prices, calculates comparisons, updates a script in a third-party repository, and confirms that the final report looks right in a desktop viewer.

**Approach.** No single standard agent pattern covers all of this, and none has to. Anthropic's tools are designed to work together, usually with one tool gathering and another processing or acting, and the patterns are starting points to be mixed. We propose three parts.

**Part 1: data and analysis.** The question needs up-to-date information and nontrivial computation, which calls for web search with code execution. Claude searches, writes Python to tabulate or chart the results, and optionally searches again when a gap appears. Code execution is server-side, so we maintain no sandbox for it.

**Part 2: repository changes.** The text editor and bash tools execute on the client, so our application determines the files and commands they reach. The repository is untrusted code, so we will constrain the working directory and enforce a command allowlist.

```json
{
  "tools": [
    { "type": "web_search_20260209", "name": "web_search" },
    { "type": "code_execution_20260521", "name": "code_execution" },
    { "type": "text_editor_20250728", "name": "str_replace_based_edit_tool" },
    { "type": "bash_20250124", "name": "bash" }
  ]
}
```

**Part 3: the visual check.** The computer use tool, which drives a desktop through screenshots, mouse and keyboard, is meant for arbitrary GUI interaction that more specific tools can't reach. Typical cases are legacy software without an API, workflows across several desktop apps, and visual verification steps. Our final check is a visual verification step, so we propose computer use for that step alone.